`automatic` and `always_awake` are closely related values of the Claude Tag `reply_mode` setting. Under `automatic` (**Respond automatically** in claude.ai), Claude reads the Slack channel and replies when it can help, and it may stop reading on its own if the channel is quiet or busy. `always_awake` (**Always awake**) behaves identically apart from one point: Claude doesn't stop reading the channel by itself. Both are set through the Claude Tag API, which is in beta for Claude Enterprise organizations only.